**`event_deltas[]` on Managed Agents session thread streams**

`event_deltas[]` is a stream parameter in Claude Managed Agents (beta) that turns on previews of text as the model generates it. A session thread's stream, at `/v1/sessions/{session_id}/threads/{thread_id}/stream`, accepts it just as the session-level stream does. Previews are scoped to the connection: it previews only the thread it is reading. As a result, a child thread's previews never show on the session-level stream, and watching a subagent live takes a connection to that subagent's thread.